A developer on a warehouse inventory assistant is writing the runbook for her Rust service. One line asks which version of the Claude API the service talks to. She searches the codebase, finds no place where anyone chose one, and nearly writes "none".

There is always one: every request to the Claude API uses an API version. The version of the Anthropic Rust SDK described here (in beta, requiring Rust 1.94.1 or later) sends `2026-10-21`. An ordinary call such as this one goes out with that value, although the code never mentions it:

```rust
let client = Client::from_env()?;
let params = MessageCreateParams::builder()
    .model(Model::ClaudeOpus5_6)
    .max_tokens(1024)
    .messages([MessageParam::user("Hello, Claude")])
    .build();
let message = client.messages().create(params).await?;
```

Her runbook entry should read `2026-10-21`. Because that value is stated for this SDK version, she records the `anthropic` crate version beside it.